`/code-review`, the command of Anthropic's code-review plugin in anthropics/claude-plugins-official, limits when an inline comment may include a committable suggestion block, meaning a proposed fix that can be committed from the comment. Small, self-contained fixes get one, provided that committing it fixes the issue entirely. Larger fixes, defined as 6+ lines, structural changes or changes spanning multiple locations, are described in the comment without a suggestion block. If follow-up steps are required, no committable suggestion is left.